# How to set the accepted issuers in the Claude Tag gateway sample

The GitHub repository anthropics/claude-tag-wif-gateway-sample holds a reference gateway that validates the Claude Tag identity tokens Anthropic attaches to each request. An issuer is the URL that a token names in its `iss` claim, and the gateway accepts only issuers on its list.

1. **Decide whether the default is enough.** With nothing configured, the gateway accepts tokens from `https://identity.anthropic.com/agents` and from no one else.
2. **Choose the variable.** Set `CLAUDE_TAG_ISSUER` to accept a different issuer. To accept several, set `CLAUDE_TAG_ISSUERS` to a comma-separated list that names every issuer to accept. When both are set, the plural variable takes precedence.
3. **Write each entry precisely.** An entry must be an https URL without a trailing slash, and a token's `iss` claim has to equal an entry exactly. A malformed list makes the gateway refuse to start.
4. **Pass the variable to the container.** With Docker, it goes on the `docker run` line:

```bash
docker run -p 8000:8000 \
  -v "$PWD/config.yaml:/app/config.yaml:ro" \
  -e EXAMPLE_API_TOKEN=... \
  -e CLAUDE_TAG_ISSUERS=... \
  claude-tag-gateway-sample
```

5. **Take out the retired issuer.** Claude Tag tokens used to come from `https://identity.anthropic.com/claude-tag`. That issuer is retired, and its discovery document and signing keys are no longer published. If it appears in either variable, remove it and restart the gateway. Tokens from the current issuer are not affected.

For each listed issuer the gateway keeps a separate key set, which it fetches from that issuer's own discovery document.